Before an agency's operations lead lets account managers connect a scheduler to Claude, he wants to see what the integration actually exposes for drafts, the posting queue, media and tags.

The Typefully listing on Claude's marketplace answers with a Tools list of 24 names. Typefully is a social media scheduler, and five of its tools concern drafts: `create_draft`, `edit_draft`, `get_draft`, `list_drafts` and `delete_draft`. Two concern the queue: `get_queue` and `get_queue_schedule`. Media has two as well, `create_media_upload` and `get_media_status`, and `create_tag` is the one tool with tags in its name. That makes ten of the 24. The operations lead can check the full list at claude.com/marketplace/plugins/typefully, where the tools appear by name, and note for his team that deleting a draft is among them.